**`resolved_count` equal to `0`**

`resolved_count`, on an `admin_connector_request_resolved` activity in the Compliance API's Activity Feed, counts the waiting members that a connector request decision answered. A value of `0` paired with a `decision` of `approved` is what Claude Enterprise records when a connector request block is removed on its own. A block closes a connector to member requests, and blocks belong to the Connectors API, which is in beta and unavailable with HIPAA readiness enabled. No field on the activity states that a block was set or removed.